Several tutoring agents share one set of notes about a school's algebra course. A teacher reports that the grading rubric was rewritten on Tuesday. The developer's script downloads the whole change history and searches it locally.

The Claude Managed Agents (beta) API can narrow the history itself. Shared notes live in a memory store, and each change is an immutable snapshot called a memory version. ListMemoryVersions, at `GET /v1/memory_stores/{memory_store_id}/memory_versions`, accepts six filters:

- `memory_id` selects one memory, meaning one text document in the store.
- `operation` selects `created`, `modified` or `deleted`.
- `session_id` filters by session.
- `api_key_id` filters by API key.
- `created_at_gte` and `created_at_lte` set the start and end of a time window.

For the rubric, the developer combines its `memory_id`, the operation `modified` and bounds covering Tuesday.